The Accounting Email Listener, a Python script in the email-agent demo of anthropics/claude-agent-sdk-demos, labels accounting mail in Gmail as 'finance', and three checks apply when it labels nothing. Confirm that the emails actually contain the keywords it searches for, such as invoice or receipt. Verify the Gmail API permissions. Finally, check the search time window, which covers the last 7 days by default.